# Decision guide: edge cases in a commerce-agents backend

Backends in Anthropic's commerce-agents repository meet several situations where a request cannot go ahead as asked, and two where a gap produces no refusal. A *family* is a product with options; a *variant* is one listed combination of them.

**Is the requested combination listed under the family?** If not, it does not exist. With no king/blush row, the product is not sold in king/blush, and the agent tells the customer that and suggests the nearest listed variant.

**Is it listed but not buyable?** Have `add_to_cart` raise `Unavailable`. Keep the message to ids: the one that is out and the sibling variants still in stock. Nothing is written, and the executor passes the message along. The retail, travel and telecom examples work this way.

**Does the store not sell this at all?** Use `NotOffered` and the `enable_*` switches rather than `Unavailable`.

**Does a merchant change go below the price floor?** The write type decides. A price update is refused. A promotion is staged with a note naming the item and the floor, since selling off stock below cost can be a deliberate operator choice. Pass each target's `PricingContext` as `pricing=` when staging so the ledger can add the note.

**Could a problem pass unnoticed?** Two can:

- A family's details return all variants in one fenced result capped by `max_fenced_chars` (default 12,000 characters). At 70 to 120 characters per row, about sixty variants fit, and an oversized result is truncated without an error. Test the largest family.
- A price field with another name, such as a fare or nightly rate, escapes the price cap until it is listed in `price_bearing_fields` on the merchant config.